A user who needs a financial model built, a set of data analyzed, or live numbers pulled in from their own data sources can ask Claude to do that work in Google Sheets. Those tasks belong to Claude for Google Sheets, which Anthropic offers as part of its Claude for Google Workspace add-on, a product in beta.